**Effort and thinking inside a tool-use loop**

The Claude API's `effort` parameter makes thinking more likely at higher levels, but it does not guarantee thinking on every request. A tool-use loop, in which an application runs the tools Claude calls and sends the results back, contains follow-up requests whose only job is processing those tool results. On models that support effort, Claude can skip thinking on such requests regardless of the level chosen, and the high levels are no exception.